**Choosing `tools` for a Claude Approvals classifier**

A custom classifier in Claude Approvals (public beta for Team and Enterprise organizations) answers a question about a pull request. The optional `tools` list in its `def.yml` lets a run do more. Every listed tool also works on pull requests from forks and outside contributors, and an author can write text that steers how the run uses it.

**To raise specific problems,** grant `findings`. The run reads parts of the review threads, reports findings as new threads, and resolves or reopens its own, up to 16 open threads.

**To leave a single note,** grant `comment`, which allows one comment of up to 5,000 characters.

**To judge a change in context,** grant `code` for read-only access to files beyond the diff.

**To tag pull requests,** consider `labels`. A run can add up to 8 labels that the repository already has and remove those it added, excluding names that start with `approvals:` or `claude-`. Withhold this tool wherever a label gates a merge, a deploy, or a workflow, since anything that reads labels can act on what the run adds.

**To route work to people,** grant `reviewers`, which adds up to 8 reviewers and removes those the run added. The prompt should name them by login, and they should have write access. Where a rule that applies reads the classifier's answer, the **Claude Approvals** check can wait for them on top of the rule's `seats`. With a policy file in a subdirectory, list the classifier only under `advisory`.

Observe mode narrows the list. While the policy file, or every rule that names the classifier and matches a changed file, says `mode: observe`, a run keeps only `findings` and `code`, and new findings can appear in the comment explaining the verdict in place of new review threads.